A single public statement can permanently open a future GNU General Public License version to a program's licensees. This happens only if the program specifies that a proxy can decide which future versions may be used: once that proxy publicly accepts a version, licensees are authorized for good to choose it for that program. The mechanism is found in section 14 of the GPL version 3, printed in the third-party notices file of Anthropic's anthropics/skills repository.